**How to set up the tres-erp-rule-suggestions skill**

The tres-erp-rule-suggestions skill, part of the TRES Finance plugin for Claude Code, guides users through creating ERP rules that map crypto transactions to accounting entries on the Tres Finance platform. Setup has three steps.

**1. Confirm the prerequisites.** Claude Code must be installed and working. A tres-finance MCP server must also be configured and connected to the organization whose rules you are building. That server gives the skill GraphQL access to the Tres Finance API.

**2. Grant the server its permissions.** The MCP config should include the tres-finance server with permissions for:

- `get_viewer`, which identifies the connected organization;
- `graphql_query` and `graphql_mutation`, which execute GraphQL queries and mutations;
- read/write access to six entities: `internalAccount`, `integrationAccount`, `erp`, `subTransaction`, `transaction` and `report`.

**3. Copy SKILL.md into a Claude Code skills location.** There are two choices, project level or user level. In each case `mkdir -p` creates the directory and `cp` places the file in it:

```bash
# Project-level
mkdir -p /path/to/project/.claude/skills/erp-rule-suggestions/
cp SKILL.md /path/to/project/.claude/skills/erp-rule-suggestions/

# Or user-level
mkdir -p ~/.claude/skills/erp-rule-suggestions/
cp SKILL.md ~/.claude/skills/erp-rule-suggestions/
```

The project-level path sits inside a project's `.claude/skills/` folder, and the user-level path sits under `~/.claude/skills/`. In both commands the target directory is named `erp-rule-suggestions`, without the `tres-` prefix that the skill's own name carries.